Questions 2 and 3 of the `/scaffold-commerce-agent` interview, part of the commerce-builder plugin, cover language and runtime. A Python project imports the anthropics/commerce-agents packages, and a project in any other language ports them. The agent can run on one of three paths: the Messages API runtime, the Agent SDK, or Managed Agents. If the runtime question is skipped, the agent becomes its own service on the Messages API runtime, using the reference's in-memory session store, with a TODO that names the app's own store.